**Q: After walking through all the factors, `/ip-legal:clearance` gives a final yes or no on whether two marks are confusingly similar, I assume?**

It does not. The clearance skill in the ip-legal plugin of Anthropic's claude-for-legal GitHub repository does not conclude on likelihood of confusion, and its memo says outright, "This skill does not conclude." It uses one of three statements instead. The first is "Similar marks found; attorney confusion assessment required before adoption." The second is "No similar marks found in the databases searched; full clearance required before adoption." The third is "Factors cut both ways; attorney judgment required." All three point to further work, either attorney judgment or a full clearance, and the skill is told never to conclude "not confusingly similar."